**What comes back if nobody has requested the connector I look up? An empty object?**

No, you get a `404`. The Get Connector Request endpoint of the Claude API, `GET /v1/organizations/connector_requests/{directory_connector_id}`, answers with `404` when no current member of the organization has asked for that connector. The condition is about current members.

Don't treat every `404` as "no requests," though. This endpoint is part of the beta Connectors API for Claude Enterprise organizations, and it also returns `404` when the header `anthropic-beta: ce-connectors-2026-09-16` is missing, or when `organization_id` names an organization your key may not read. Rule those causes out before concluding that nobody asked.